**`SECRETS.local.md` and credential handling**

`SECRETS.local.md` is the gitignored file where the Code Modernization plugin inventories the credentials it discovers. Outside git, the inventory goes to `~/.modernize/<name>/`, where `<name>` is the label chosen for the system. Discovered credentials are masked, as in `AKIA****`, so that secrets stay out of shared artifacts. The `harden` command keeps credential-removal hunks in a separate gitignored patch. With `--show-secrets`, raw values are written to the quarantine file only.